# Claude for Microsoft 365 under the Enterprise Admin Console

Claude for Microsoft 365 is the add-in that appears as Claude for Excel, Claude for PowerPoint, Claude for Word, and Claude for Outlook. An organization that already manages Claude Desktop from the Enterprise Admin Console can manage this add-in there as well. The console turns on sign-in from the add-in and holds the add-in's settings.

## What travels where

A member opens the add-in and signs in with their Claude account. The add-in then receives its connection and its settings from the console. Prompts take a separate path: they still go to the organization's gateway or cloud provider.

## Where the console's control ends

Console settings reach only those members who sign in to this organization, and members can change the connection. Access therefore has to be controlled at the gateway or provider.

The "Log in" button is also open to other accounts. A member who selects it can use a different paid Claude account or organization, and this holds whether the organization's sign-in switch is on or off. On a personal plan, for example, the add-in sends prompts and document content to Anthropic, and none of the console settings apply.

## Tenant restrictions

Tenant restrictions are a network-level control that blocks personal plans and organizations the admin doesn't allow. The allowed list must contain this organization's ID, shown as the "Value" under "Desktop sign-in" on the Connection page. The control requires a proxy with TLS inspection and covers only the traffic that passes through that proxy. A member on a phone, a home network, or any other device or network outside the proxy can still authorize the sign-in.